An IT administrator has set up her company's search project in Claude, and two colleagues report different results for the same question. She wants to know whether something is broken, and what will happen when she adds an internal tool that signs in with a single API key.

The project is the one named "Ask [Your Company Name]" in Claude's sidebar, which an admin connects to company-wide sources. Its results follow each user's own permissions in each connected tool, so people with different access can see different material. There is one exception. With a custom connector set up with a shared credential, such as an API key, everyone sees whatever that credential can access. Before adding the internal tool that way, she should check what the key can reach.